`defer_loading: true` is the flag to set when a file-reading tool is appended to `tools` in a running Claude conversation, since adding a regular tool counts as an edit under the preserved-thinking check. A `tool_addition` block then announces the tool, with this beta enabled:

```
anthropic-beta: mid-conversation-tool-changes-2026-07-01
```

The method depends on `tools` already holding a non-deferred tool. Where there is none, add a regular tool instead, in the same request that moves the file's text and deletes all earlier `thinking` and `redacted_thinking` blocks as a recorded strip.